**Is keeping data for 30 days something I opt into for Claude on Google Cloud, or is it mandatory for certain models?**

It's mandatory for one group of models. On Claude Models on Google Cloud (Google managed), the models designated as Covered Models require 30-day data retention. The only exception is if you qualify to use them with zero data retention, and your account team can tell you whether you do.

Claude Opus 5.6 is one of these Covered Models. You satisfy its retention requirement by turning on a setting called data sharing. Know what that setting does before you enable it: Anthropic gets access to the prompts you send to Claude Opus 5.6 and to the responses the model returns.